**The `status` field in the MCP Registry**

`status` is the exception to a general rule in the MCP Registry (currently in preview): server metadata is generally immutable, but this field may be updated. Values it can change to include `"deprecated"` and `"deleted"`. Aggregators, the downstream services that persist registry data in their own stores, are recommended to keep their copy of each server's `status` up to date.